**`--purpose=encryption --protection-level=hsm` for an EFS key**

These are the flags used with `gcloud kms keys create` when a platform makes its own optional key for Enterprise Frontier Safeguards (EFS, beta) on Claude models on Google Cloud. The key goes in a key ring, which is created first. Choose a `LOCATION` that fits your data residency rules. The resulting key isn't limited to one EFS region and can serve several.

```bash
gcloud kms keyrings create KEY_RING \
  --project=KEY_PROJECT_ID --location=LOCATION

gcloud kms keys create KEY \
  --project=KEY_PROJECT_ID --keyring=KEY_RING --location=LOCATION \
  --purpose=encryption --protection-level=hsm
```